**A passing suite is not a safety check**

Someone deciding whether a Claude Code plugin is safe can't use its eval scores as evidence, however high they are. The limits placed on an eval run apply to the agent being tested and to what that agent can reach, while the code the plugin ships isn't held back by them. This holds for every suite executed with `claude plugin eval`, the plugin testing command in Claude Code v2.1.269 and later.